**Q: What do I actually get back when the report-builder skill runs?**

You get two things on every run: a chat summary first, then an XLSX workbook, which is a spreadsheet file. The report-builder skill is part of Anthropic's small-business plugin, published in the anthropics/knowledge-work-plugins GitHub repository, and its output template tells Claude to produce both artifacts in that order.

The template also ranks them: "The summary is the product. The workbook is the appendix." The message in chat carries the main point, the metrics and the findings, while the workbook holds the supporting tables and the raw data behind them.